Amara is a technical writer whose company keeps its product guides, its internal knowledge base and its meeting notes in Notion. She would like Claude Code to work with those pages alongside the code it already sees.

Notion MCP is the relevant entry in the MCP reference of the claude-automation-recommender skill, which belongs to the claude-code-setup plugin in anthropics/claude-plugins-official. MCP stands for Model Context Protocol, and its servers connect Claude to external tools and services. The reference lists Notion MCP as best for "Notion workspace for documentation" and recommends it in three situations. Where Notion holds the docs, the example use is reading and updating pages. Where it holds a knowledge base, the use is searching documentation. For meeting notes, the use is creating summaries. All three match how Amara's company uses its workspace.